Claude Fable 5.1 outscored pre-release Claude Fable 5.2 at each matching effort level when Anthropic ran both on DeepResearch Bench II, a rubric-graded research benchmark, on November 3, 2026. Fable 5.2 trailed by 5.8 points at `low`, 7.0 at `medium`, and 4.7 at `high`, and none of the 95% intervals reached zero. It was also cheaper: 61% less per task at `low`, 54% less at `medium`, and 20% less at `high`. All figures apply to the 44 tasks that every setting answered and the Claude Opus 4.6 judge fully graded.